**Delete a Memory Store (Amazon Bedrock, beta): method and path**

Delete a Memory Store is a beta endpoint of the Claude API on Amazon Bedrock. It removes a single memory store, identified by its ID in the URL. The call uses the HTTP method DELETE, and the placeholder `{memory_store_id}` is replaced with the ID of the store being removed:

```
DELETE /anthropic/v1/memory_stores/{memory_store_id}
```

The operation is final. Once a store has been deleted through this endpoint, the deletion can't be undone.